Three workers each returned a complete proof in the same round, and a cryptographer wonders which one gets checked, and how often. The audit rule of `/math-proof:siege` (math-proof plugin) applies every round. Whenever a result file gives a complete written proof or refutation of the goal that fewer than two verify queries have certified, the round must include the missing one or two independent verify queries, which are step-by-step checks of the written argument. This also covers a goal that the judge sub-agent raised away from, but not the refutation of a goal it raised to. When several files give complete proofs, the judge picks the most complete one and sends both verify queries against that same chain. Two certifications satisfy the gate. A third is added only if it checks something the two do not.